A user looking for the result of a scheduled task, or for an artifact, should open the `~/Claude/` folder in their home directory. If the item is instead a file Claude created in a project during a Claude Cowork session, the project's own folders hold it. These are the save locations in Claude Desktop on a third-party provider, which Anthropic calls Claude Desktop on 3P.